# Glossary: vocabulary of Google Cloud bucket registration

These terms appear when you register a Google Cloud Storage bucket for customer-owned storage in Enterprise Frontier Safeguards (beta).

**External Storage.** The Admin API's name for Anthropic's record of your bucket. Creating one makes nothing in Google Cloud; it lets the Claude Console fill in your Terraform commands.

**Storage destination.** What the Claude Console calls that same record.

**`create()`.** In the Python SDK, `client.beta.organization.external_storage.create()` performs the registration. Its arguments are `display_name` and `provider_config`.

**`provider_config`.** A dict holding `type` (`"gcp"`), `project_number`, `bucket_name` and `region`. To change one of these before any workspace uses the bucket, delete the External Storage and register the bucket afresh.

**`id`.** The record's identifier, which later setup steps use.

**`pending_configuration`.** The `status.type` of a newly registered record. This excerpt shows a fresh response:

```json
{
  "type": "external_storage",
  "id": "estrg_01SDCCSbTxrXDpWc1phhtcfK",
  "status": {
    "type": "pending_configuration"
  },
  "setup_template_version": null
}
```

The last three entries are values of `error.details.error_code` on a failed registration.

**`grant_required`.** Anthropic's approval for the organization to use customer-owned storage is missing.

**`organization_not_eligible`.** Customer-owned storage isn't offered to the organization. The error's `message` explains why or directs you to your Anthropic account team.

**`provider_not_allowed`.** The organization can't use Google Cloud Storage for customer-owned storage. Contact the account team.